Rewinding to a file checkpoint in a Claude Agent SDK app does two things: files that Claude Code created are deleted, and files it modified get back the content they had at the checkpoint. With Claude Code v2.1.216 or later, certain files are passed over instead. These include symlinks and hard links, a file whose parent directory now resolves somewhere else, and a file whose backup can't be read safely. To learn how many files were passed over for such reasons, check the `skippedLinks` field of `RewindFilesResult`.